**Where do the K-12 teacher skills get state standards from, and what happens if I run them somewhere other than Claude for Teachers?**

The skills in anthropics/k12-teacher-skills are written to make effective use of the Learning Commons Knowledge Graph, a Claude connector. It gives Claude access to academic standards across all 50 states, along with the progressions beneath those standards. Every teacher using Claude for Teachers has this connector included. In another environment, check whether those tools are available to you. The repository's README advises you to "adapt the skills if your environment does not have access to these tools," since the skills as written are built around the connector.